**Our custom tool asks a human "OK to deploy?". The agent pauses until they answer, right?**

Not in a Claude Managed Agents session with async tools enabled. In that mode the agent keeps working while calls are open, and an approval holds only the one call it belongs to. The agent's other work goes on while the call waits for your decision, and a custom tool that asks a person doesn't stop that work either.

Put the gate on the action. One way is to set `always_ask` on the tool that performs the deployment, so that call itself needs a confirmation. The other is to check the approval inside your own code that performs the deployment. A separate "ask first" tool gates nothing but itself.